**Linear token growth in a ticket-processing agent**

Linear token growth is what the Claude Cookbook recipe "Automatic context compaction" (November 24, 2025) calls the result of processing 20-30 support tickets in sequence within one conversation. In its customer service example, written with the Anthropic Python SDK, the history collects tool results from every classification, every knowledge base search and every drafted response. Automatic context compaction addresses this buildup by replacing the history with a summary once token usage exceeds a configurable threshold.